Asha, a procurement lead, has already negotiated a spending commitment with Anthropic and also holds some credits. Her company plans to link its Claude Platform organization in Linear, the product development system, and she wants to know what she can pay with and what will show up elsewhere.

Linear's Claude Marketplace listing sets out the terms of linked billing, a beta feature available when Anthropic bills the organization directly. Once linked, Claude usage in Linear is billed by Anthropic, and Asha can apply the existing Anthropic commitment or pay as you go. The listing warns that some credits can't be used, so she should not assume her credits will cover it. Any subscription Linear charges stays outside this arrangement and is billed separately, so her budget needs its own line for it.